**One pattern for every Zoom Windows SDK feature**

Learning a single 3-step pattern is enough to implement any feature of Zoom's Windows Meeting SDK, claims a skill in Anthropic's knowledge-work-plugins repository. The claim rests on uniformity: each controller is a singleton, each event listener follows the observer pattern, and all features are built the same way. That skill, zoom-meeting-sdk-windows, calls the architecture "Beautifully Consistent" and explains it in the SDK Architecture Pattern document, `concepts/sdk-architecture-pattern.md`.